`client.beta.organization.claude_tag.bundles.credentials.create` in the Python SDK adds a credential to a Bundle through the Claude Tag API (beta, Claude Enterprise organizations only). The Bundle ID is the first argument. This call adds a Google service account key read from a file and prints the new credential's ID:

```python
from pathlib import Path
import anthropic

client = anthropic.Anthropic()

credential = client.beta.organization.claude_tag.bundles.credentials.create(
    "capp_011CZkZjLP1cWxj5EtMmdgbq",
    display_name="Cloud Storage reports",
    allowed_hosts=["storage.googleapis.com"],
    auth={
        "type": "gcp_service_account_key",
        "key": Path("service-account-key.json").read_text(),
        "scope": "https://www.googleapis.com/auth/devstorage.read_only",
    },
)

print(credential.id)
```